The gap-surfacer skill in Anthropic's claude-for-legal regulatory-legal plugin uses three `gap_type` values for gaps that call for policy work. `partial` means the policy addresses the topic without fully covering the new requirement and needs an amendment. `full` means the policy contradicts or silently omits the requirement and needs a rewrite or a new section. `new-policy` means no existing policy covers the requirement, so one must be drafted. Each of the three typically gets a reminder 30 days before its due date.